**Naming an offering by the freedom its customers have**

When the customers of a business that builds on Claude (its "end customers") can both instruct Claude freely and receive unrestricted results, Claude Platform calls that offering promptable. If the business reliably restricts what those customers can ask, what they can get back, or the two together, the term is non-promptable. The restriction has to be reliable for the second label to fit.